**Getting source references for an article that is not a PDF**

When your material is an article held as plain text, you can still have Claude show where each piece of information came from. Place the text in a Claude API `document` block whose source type is `text`, give it a title and enable citations, the same feature used with PDF files. This Python example passes the article in the variable `article_text`:

```python
{
    "type": "document",
    "source": {
        "type": "text",
        "media_type": "text/plain",
        "data": article_text,
    },
    "title": "earth_article",
    "citations": { "enabled": True }
}
```